Comparing 09:00 with 08:00 on the same Monday says nothing about whether traffic is abnormal, since load follows daily and weekly patterns; the fair baseline is that hour on earlier Mondays. Finding when a problem began needs a different baseline, namely the few minutes preceding onset, where the step becomes visible. Choosing the comparison according to the question being asked is a rule in the investigation checklist of `incident-investigate`, a skill in Anthropic's claude-tag-oncall plugin.